`signal` is the required name for any public parameter or option of type `AbortSignal` in the Anthropic SDK for TypeScript. For hand-written string literal unions, the required form for values of more than one word is `snake_case`. That second requirement has three exceptions: names set by an outside standard, unions of method names, and `x-stainless-helper` tags. Reviewers find both rules in the REVIEW.md file of anthropic-sdk-typescript.